Tax counsel has just delivered its analysis, and the employment attorney running the company's overseas hiring project wants to mark that task finished. He is looking for the way to record progress without starting the plan over.

The answer is printed at the bottom of the plan itself. The international-expansion skill, in the employment-legal plugin of Anthropic's claude-for-legal repository, ends its output plan by telling the user to run this command to update status as items close:

```
/employment-legal:expansion-update [country]
```

He puts the country of the expansion in place of `[country]`. The open items are stored in the expansion tracker, a YAML file that persists across sessions, where each item's `status` is open, in-progress, done or blocked. The update command is also one of the two commands that load the skill; the other is /expansion-kickoff.